An engineer who founded a bicycle-parts company holds one US patent on a gear mechanism and another on a frame's ornamental look, and she asks her attorney what each will cost to keep. The portfolio skill in Anthropic's claude-for-legal ip-legal plugin treats the two differently. For a US utility patent, maintenance fees are due 3.5, 7.5 and 11.5 years from grant, with a 6-month grace window with surcharge; after that, revival by petition may be possible if the lapse was unintentional. A US design patent has no maintenance fees and needs no mid-term action. Its term is 15 years from grant for applications filed on or after May 13, 2015, and 14 years if filed earlier. The skill says to confirm computed dates with the USPTO, for example in Patent Center, before paying.